The keychain hand-off in the MCP Inspector runs on a machine that has been keeping credentials in the file secret store (`secrets.json`) and then gains an OS keychain. After libsecret is installed or a Secret Service is started, the next start selects the keychain and moves the file's contents into it. If the keychain already holds a value for an entry, that value wins over the file's. The Inspector deletes the file only once every entry is accounted for, and it leaves in place a file that it can't decrypt.